Improvements of 10-100x are often seen from one kind of fix, which can bring response times down from seconds to milliseconds. The fix is the elimination of N+1 queries, meaning database calls made inside loops. Anthropic gives this estimate in its October 6, 2025 article "Optimize code performance quickly," where it also says that the size of any performance gain depends on where the code starts.